Tomorrow morning Oskar will call the head of procurement at a hospital supply distributor, a man he has never met. He has a name and a title, and no idea whether to open with numbers or with conversation.

The `buyer-read` skill in the Humantic AI plugin for Claude handles this case. It looks at one specific person and works out three things: the way that person communicates, what motivates them, and how a seller should approach them. It is meant for the time before a seller reaches out, calls or pitches, which is where Oskar stands tonight. The plugin's listing says the skill fits requests like "who is this person" or "how should I approach them". With the plugin added, Oskar can name the procurement head and ask Claude in those words.